An administrator in a Claude Enterprise organization who wants to give an organization-owned Plugin an installation setting, or change the one it holds, can do so for everyone at once or for one RBAC Group. Both cases use the same request in the Claude Plugins API: a POST to `/v1/organizations/plugins/{plugin_id}/installation_settings/{target}`. The operation is named Set Plugin Installation Setting. Member-owned Plugins have shares instead of installation settings, so this path returns 404 for them.